The business-pulse skill in Anthropic's Small Business plugin comes with two scheduled presets for its pulse report. The Monday preset runs at the start of the week and is a full, forward-looking pulse covering what's coming and what needs attention. The Friday preset runs at the end of the week and is a recap covering what moved, what closed, and what slipped.